This header row is rejected when used in a TRES Finance bulk transaction CSV upload:

```
year,month,day,time,wallet_address,third_party,network,direction,type,asset_identifier,amount,fiat_value,fiat_currency,hash,transfer_id,function_name,method_id
```

Its names are programmatic keys in snake_case, while TRES expects human-readable display names with spaces and title case. Writing headers this way is the common mistake that `tres-upload-tx-header-validation`, a skill from the TRES Finance plugin for Claude Code, exists to prevent.